A generic health number attached to each deal is of little use in a sales pipeline meeting. For a score that matches how the manager judges deals, Claude Cowork has to be given that manager's rubric in the prompt, with wording like "hygiene, real next step, age in stage." Claude Academy states this prompting tip as "Spell out your scoring criteria."